**An old tutorial says to get JSON out of Claude by writing the opening `{` as the final assistant message. Still good advice?**

Not for Claude 4.6 and later models or Claude Mythos Preview. That trick is assistant message prefill, and the Claude API rejects it on those models with a 400 `invalid_request_error`. Remove the partial assistant turn so that the conversation ends with a user message, then shape the output another way. You have three replacements: structured outputs, on models that support the feature; the `output_config.format` setting; or instructions in the system prompt describing the response you want. Check model support before picking structured outputs.